Switching a Bedrock application over to Claude Sonnet 5.6 or Claude Opus 5.6 brings an endpoint's restrictions along with the new model. One example is a top-level `cache_control`, which that endpoint refuses with a 400, so explicit cache breakpoints are needed. The endpoint is `bedrock-runtime`, the sole one on Amazon Bedrock for both models unless the docs add Mantle, and its list of missing features should be read before the switch.